**Query mapping inside `transfer_labels`**

`transfer_labels`, defined in the scvi-tools label transfer reference of the bio-research plugin in Anthropic's knowledge-work-plugins repository, maps the unannotated query onto the trained scANVI reference model, `scanvi_ref`. It calls `prepare_query_anndata` on the query, creates the query model with `load_query_data`, and trains that model with `max_epochs=100` and a weight decay of 0.0 passed in `plan_kwargs`.

```python
scvi.model.SCANVI.prepare_query_anndata(adata_query, scanvi_ref)
scanvi_query = scvi.model.SCANVI.load_query_data(adata_query, scanvi_ref)
scanvi_query.train(max_epochs=100, plan_kwargs={"weight_decay": 0.0})
```